**Q: My Claude API citations always point to sentences. Can I decide myself how big the cited pieces are?**

Yes, by switching the document type. In the Claude API citations feature, which all current Claude models support, a plain text document is chunked into sentences automatically. Claude can cite one sentence or several together, but never text smaller than a sentence, and the split is made for you.

A custom content document gives you complete control over citation granularity, meaning the size of the pieces that citations point to. You supply the chunks yourself as text blocks, in a document block whose `source` has `"type": "content"`. Use plain text when sentence-level citations suit you, and custom content when you want to set the boundaries yourself.